The `breakdown-to-next-report` skill in Anthropic's Claude for Manufacturing plugin is laid out in five steps:

1. A machine goes down.
2. The evidence is read together.
3. The likely causes are ranked.
4. The technician works the list.
5. The diagnosis and the resulting downtime feed into the next production report's downtime log and exceptions.

The last step runs through the plugin's `daily-production-report` skill.